**I thought the built-in terminal in Claude Desktop's Code tab worked in every SSH session, but I'm connected to a Windows box and it's not there.**

It doesn't cover every case. The integrated terminal, the pane for running commands alongside a session, is available in local sessions and SSH sessions, but there are two situations where it can be missing: some WSL sessions, and some SSH sessions where the remote machine runs Windows. Yours is the second one. You have two workarounds there. Ask Claude to run the commands for you in the session, or connect to the machine with `ssh` from your own terminal and run them yourself.